When Node.js is already present in a dev container, there is no need to add the Node.js feature before installing the Claude Code CLI. A container built on a Node.js image qualifies, and so does one that uses nvm; with nvm pre-installed, the Node.js installation already there is the one that gets used. Such containers can list `"ghcr.io/anthropics/devcontainer-features/claude-code:1": {}` on its own in `features`, which adds the `claude-code` Dev Container Feature from anthropics/devcontainer-features.